Knowing a sandbox's nonce is not enough to fetch its CMA work item on the direct path. The connection must also come from the address of that sandbox's own pod, and the pod must be seen Running, so requests are rejected once the pod is deleted or its address changes. Unclear cases are denied as well. The nonce itself is compared in constant time against live sandboxes. It travels to `GET /work-item` on `cma-dispatcher` (anthropics/anthropic-cli, `-claim-mode` `direct`) in the `X-CMA-Assignment-Nonce` header.